The `mcp*.log` files in Claude Desktop's log directory are the logs to read when debugging a Model Context Protocol (MCP) server in that client. Each operating system has its own command for displaying them.

macOS:

```bash
tail -n 20 -F ~/Library/Logs/Claude/mcp*.log
```

Linux:

```bash
tail -n 20 -F ~/.config/Claude/logs/mcp*.log
```

Windows, in PowerShell:

```powershell
type "$env:AppData\Claude\logs\mcp*.log"
```

The macOS and Linux commands differ only in the directory path.